**I'm taking inventory of the Payhawk plugin for Claude. Apart from the expense, approval and card tools, what else is on its tool list?**

Twelve more tools appear in the Claude marketplace listing for Payhawk, the spend management platform. Five have names pointing to budgets, funds, exchange rates, invoices and merchants: budgets, get_fund_account, get_fx_rate, get_invoice_inbox and get_merchant. Two have "payql" in their names, execute_payql_query_async and get_payql_catalog. Another pair refers to playbooks, draft_playbook and get_playbook. Job status appears in get_job_status and get_agent_job_status, and the remaining tool is dispatch_widget_action. These sit on the same list as expense, approval and card tools such as create_expense, approve_or_return and get_card.